**How to find the Zoom endpoints for a meeting with registration**

These steps name the Zoom Meetings API operations for setting up registration, as listed in the REST API reference of the Zoom plugin for Claude (`partner-built/zoom-plugin/skills/rest-api/references/meetings.md` in anthropics/knowledge-work-plugins). Paths follow the base URL `https://api.zoom.us/v2`, and operation IDs appear in parentheses. Scopes are defined per operation, so check each operation's API Hub page for the exact scopes before implementing it.

1. Create the meeting under a user with `POST /users/{userId}/meetings` (`meetingCreate`). To see that user's meetings, call `GET /users/{userId}/meetings` (`meetings`), or `GET /users/{userId}/upcoming_meetings` (`listUpcomingMeeting`) for upcoming ones.
2. Review the registration questions with `GET /meetings/{meetingId}/registrants/questions` (`meetingRegistrantsQuestionsGet`), and change them with `PATCH` on the same path (`meetingRegistrantQuestionUpdate`).
3. Prepare the invitation. `GET /meetings/{meetingId}/invitation` returns it (`meetingInvitation`), and `POST /meetings/{meetingId}/invite_links` creates the meeting's invite links (`meetingInviteLinksCreate`).
4. Add people. One registrant is added with `POST /meetings/{meetingId}/registrants` (`meetingRegistrantCreate`), and a batch with `POST /meetings/{meetingId}/batch_registrants` (`addBatchRegistrants`).
5. Check who is registered with `GET /meetings/{meetingId}/registrants` (`meetingRegistrants`). For one person, use `/meetings/{meetingId}/registrants/{registrantId}`, where `GET` fetches the registrant (`meetingRegistrantGet`) and `DELETE` removes them (`meetingregistrantdelete`, written entirely in lowercase).
6. Change a registrant's status with `PUT /meetings/{meetingId}/registrants/status` (`meetingRegistrantStatus`). This call uses `PUT`, unlike the `PATCH` that updates questions in step 2.